**What does the `traceparent` my MCP server gets from the Claude API refer to?**

It references an MCP client span in API tracing, the Claude API's OpenTelemetry tracing feature. On December 15, 2026, API tracing began covering the requests and notifications that the API sends to your MCP servers, such as `initialize`, `tools/list`, and `tools/call`. Each one got its own MCP client span, both on the Messages API and in Managed Agents sessions. When a `tools/call` request arrives at your server, the `traceparent` that comes with it points to the span for that request, which lets you match what your server handled to the API's trace.